The Text Editor Tool's `view` command drives a simple file analysis. With version `text_editor_20250728` on Claude 4 and later models, a prompt such as "Write a one sentence description of the code in the ./main.py file" leads Claude to send a tool use request with this input:

```json
{"command": "view", "path": "./main.py"}
```

The developer's server reads the file and sends its contents back as a tool result. Claude then replies in text, basing its description on the code it received.